Ten minutes is how long you have to respond when Claude Desktop on macOS 14 or later asks about a connected folder that was renamed or moved. Let that time pass and the question disappears, with the session still lacking the folder. The keyboard can't accept for you: the Return key has no effect, while Escape declines just as **Not now** does. Keeping access therefore takes a click on **Keep connected** in the renamed-folder prompt.